# Pull request description: point certificates.caSecret at the new tunnel CA

**What changes.** One value for our Claude Enterprise MCP tunnel, deployed from the Helm chart through Argo CD with a certificate authority (CA) and key that we supply. `certificates.caSecret` moves from `tunnel-ca` to `tunnel-ca-next`. This description is our record of the old name.

**Before merging.** An Owner has added the new CA to the tunnel. In each cluster, create the Secret under the unused name, from the directory holding the new files. Swap in the install's name wherever it isn't `mcp-tunnel`.

```bash
kubectl -n mcp-tunnel create secret generic tunnel-ca-next \
  --from-file=ca.crt --from-file=ca.key
```

**Rollout.** Setup has to run again to issue a server certificate from the new CA. Run one full sync with `setup.skip: false`, then put it back to `true`. A cluster managed with plain Helm would use `helm upgrade` at the recorded chart version and digest, with `-f values.yaml` and `--set setup.force=true`. Either way the new certificate is in service after this step, and `helm rollback` doesn't reverse it.

**If `openssl verify` doesn't print `OK` against the new `ca.crt`.** Revoke nothing, fix any setup error and redo the issuing step. Don't edit the old name recorded above. When the check passes and the deployment restarts, wait for the rollout to end and for this list to contain no old pod:

```bash
kubectl -n mcp-tunnel get pods -l app.kubernetes.io/component=gateway
```

**Revert plan.** It is valid only while the old CA is active and has more than 90 days left.

1. Set `certificates.caSecret` to `tunnel-ca` and run setup the same way.
2. Repeat the check and restart with the old `ca.crt`, before anyone revokes the new CA.
3. Leave the old CA unrevoked.
4. Revoke the unused certificate and delete `tunnel-ca-next`.